**Q: Checklist of what I need before onboarding a first customer to Enterprise Frontier Safeguards?**

The standard Enterprise Frontier Safeguards (EFS) onboarding flow on Claude Platform has four prerequisites:

1. **Setup:** your organization is already set up to offer EFS.
2. **Eligibility list:** you have the newest version of Anthropic's eligibility list.
3. **Matching script:** your Anthropic account team has given you the script and its instructions.
4. **Credential:** you hold a credential for onboarding calls, with the Developer role or higher.

Check where the credential comes from. It has to belong to the organization that carries your customers' traffic. If Anthropic told you that your customers apply directly, the list and the script drop out of this checklist.